The guest services director of a hotel group worries that an automated assistant will feel stiff. She wants guests to be able to work out a changed booking with it in a real back-and-forth exchange, and she is reading what vendors say about tone. Anthropic addresses this on its AI agents solutions page under the heading "AI agents with a human touch." The claim there is that "Claude's conversational style leads to true collaboration between AI agents and users." In Anthropic's account, the cause is the way Claude converses, and the result is that the agent and the person using it work together. For the director, the users in that sentence would be her guests. The statement is Anthropic's description of Claude in general and is not tied to a named model version.